**My CLAUDE.md says "format code nicely" and the results from Claude Code are all over the place. How should I word things?**

State exactly what you want. "Use 2-space indentation" gets followed better than "format code nicely," because specific, concise instructions in CLAUDE.md are applied more consistently than vague ones. Also compare your CLAUDE.md files with each other, for instance the user-level file and the project file. When two of them give different guidance for the same behavior, Claude may choose one arbitrarily, which can look like random results. Running `/memory` lists your CLAUDE.md files so you can open them and remove the contradiction.